**Q: Some of my MCP operations take ages, and I'd like status updates along the way, plus a way to pass along logs. Does the protocol have anything for that, or do I invent my own messages?**

The Model Context Protocol (MCP) already defines a message type for each need. A Progress Notification gives updates on long-running operations, and a Logging Message Notification carries system log messages. Both are notification messages, which means they are one-way and the receiver is not required to respond.

Keep the transport in mind as you design this. Some MCP transports, such as the streamable HTTP transport, limit which types of messages can flow in which directions.